Declan is a freelance marketer with a new client, a family-owned restaurant, and he wants to check whether a particular warm color theme suits a pitch deck for them before he commits to it. The theme is Golden Hour, from the theme-factory skill in Anthropic's anthropics/skills repository on GitHub.

Its file lists the work it is best used for: "Restaurant presentations, hospitality brands, fall campaigns, cozy lifestyle content, artisan products." Declan's deck falls under the first item, restaurant presentations, so the theme's own recommendation covers his case.

The same list tells him where else Golden Hour fits among his clients. A hotel would count as a hospitality brand, an October promotion as a fall campaign, and a candle maker's goods as artisan products. He finds the list in `skills/theme-factory/themes/golden-hour.md`.